Text blocks are the units that carry citations in a Claude API response. With the citations feature enabled on your documents, the response might include multiple text blocks. Each of them can contain a claim that Claude makes together with a list of citations supporting that claim, where a citation is a reference to a specific location in a provided document. Code that reads such a response needs to allow for more than one block.